**Plan, header, key: what gates the Claude Tag API?**

*Q: I've been assuming the Claude Tag API is generally available and works with whichever API key I already have. True?*

Neither assumption holds. The Claude Tag API, which changes whether Claude is on in Slack and how it behaves, is in beta, and its beta header is `experimental-claude-tag-2026-10-21`. It is available to Claude Enterprise organizations only. The credential it needs is an Enterprise Admin API key. For Python, place that key in the `ANTHROPIC_API_KEY` environment variable and create the client without arguments:

```python
client = anthropic.Anthropic()

page = client.beta.organization.claude_tag.slack_channels.list(
    slack_workspace_id="T01ABCD2EFG",
    slack_channel_id="C05HJKL6MNP",
)
```

The channel and workspace methods sit under `client.beta.organization.claude_tag`.